**"Common Patterns Across Dialects" table**

"Common Patterns Across Dialects" is a table in the SQL dialect reference of the data-context-extractor skill, part of the data plugin in Anthropic's knowledge-work-plugins repository. It compares BigQuery, Snowflake, PostgreSQL and Databricks. PostgreSQL differs on the current date and the current timestamp:

```
BigQuery, Snowflake, Databricks:  CURRENT_DATE()   CURRENT_TIMESTAMP()
PostgreSQL:                       CURRENT_DATE     NOW()
```

The remaining rows are identical for all four: `CONCAT()` or `||` for string concatenation, `COALESCE()`, `CASE WHEN` and `COUNT(DISTINCT x)`.